To save setup time, the developer of a spreadsheet copilot tags every request to Claude with one identifier, whichever business sent it. One of those businesses, a consultancy, also passes Claude on to its own clients.

That shortcut breaks the requirements for offering Enterprise Frontier Safeguards (EFS) to end customers, which are your own customers. Requests are attributed by sending a user profile's ID on each one. The copilot is classified as a promptable offering, so its traffic must not go under a shared user profile.

Create a single user profile for each end customer and send that customer's ID on its requests. An end customer that serves Claude to its own customers needs two user profiles, which applies to the consultancy. With 20 ordinary businesses plus the consultancy, the copilot needs 22 user profiles.